A litigation partner knows that her firm's old testimony records hold useful material, and she wishes she could put one question to the whole collection without opening files one by one. Steno, a legal support company offering court reporting and remote depositions, built a product for this purpose called Transcript Genius. It is an AI-powered transcript analysis platform, and Steno chose Claude 3 Opus, on the Claude Platform, to drive it. With Transcript Genius, attorneys can search, analyze and interrogate their firm's entire repository of transcripts, which are the written records of legal proceedings such as depositions. The partner would ask her question of that repository, and Steno designed the platform to provide a hyperlink to the exact location that it cites within a transcript.